# Reading an `off` result in the auto mode server check on self-hosted Claude Code runners

Self-hosted environments, in public beta on Team and Enterprise plans, run Claude Code cloud sessions on runners that you deploy inside your own network. A session in auto mode can receive a server-side classifier review. Without it, the session can stop to ask for approval, have actions denied, or fall back to classifier requests that some accounts are billed for.

With Claude Code v2.1.341 or later on both the runner and the session, the runner logs a line containing `auto mode server check`. A line ending in `on` is the session's report that the review reached it. A line ending in `off reason=<reason>` says that one or more of the session's model requests went without the review. A single unreviewed request is enough to produce `off`. The line's wording can change in any release.

The reason directs the response. With `network_or_provider`, look at the network path: have your proxy or gateway pass the review request and its results through. When no proxy or gateway sits in the path, report an issue to confirm whether your provider and region have the review.

The reasons `variable_off` and `betas_off` point to variables in your own configuration. Everything else, including `anthropic`, `set_by_server` and `rules_too_large`, calls for patience first: test again later, and if the same reason comes back, report an issue with the session's ID.

One case needs no action. Claude Tag sessions, which people start from a channel in a scope an Owner routed to the environment, can go without the review when Anthropic hasn't turned it on for them. If that describes your organization and such a session shows `anthropic` or `set_by_server`, leave your setup unchanged.